`jwks_source` is a string field of the `platform_federation_issuer_created` activity, which `GET /v1/compliance/activities` in the Claude API returns when an OIDC federation issuer (a registered external identity provider) is created. The field states how the issuer's token-signing keys are obtained. Three values are typical: "discovery" refers to the issuer's OIDC discovery document, "explicit_url" refers to a fixed JWKS URL, and "inline" means the keys were supplied directly at registration. The list isn't closed, since an unrecognized source is recorded verbatim.